**Field guide: scanning `messages` before you compact**

On-demand compaction is the Claude Messages API beta (`compact-2026-09-04`) that turns a conversation into one signed `compaction` block when your application asks. Before sending the request, look through the history and sort what you find into three groups.

**Content that blocks the request.** Async tools can produce a `tool_result` block with `status: "running"`. Any request that sets `compaction` while such a block is in `messages` fails with a 400 error. The presence of the block is what counts, so the error persists after the tool has finished, until the block is no longer in `messages`.

**Content that disappears.** The summary can't carry four things:

1. images
2. documents
3. `container_upload` blocks
4. fetched URLs

Consider a session in which a user shared a floor plan image in the second turn. After the block replaces that turn, a question about the kitchen's dimensions needs the image uploaded again or the measurements restated.

**Content that loses its force.** A `role: "system"` message sent mid-conversation is summarized like its neighbors when it lies in the summarized range. An instruction in it, such as "answer in metric units", no longer applies once the block stands in its place. Note each one that still matters so it can be stated again in a new system message.

After the request succeeds, the block opens `messages`, and it works with prompt caching. Placing `cache_control` on it sets a cache breakpoint after the summary.